In a bike-share operator's MCP server, each tool takes an extra argument in which the calling agent states its own name. The station-rebalancing agent is supposed to get different rights from the refunds agent, but the MCP server has no way to check that the stated name is true.

Agent identity in self-hosted Claude Managed Agents gives it something verifiable. The Managed Agents server signs a short-lived JSON Web Token (JWT) that names the agent and sends it with that agent's MCP calls. The receiver, meaning the MCP server or a gateway, checks the token against public keys that the operator publishes, and can then grant access agent by agent.

The rollout order matters. The receiver has to be set up to accept an agent's tokens before that agent starts sending them; otherwise the agent's calls can fail.